**Q: `main.log` says `Cowork is not in host-loop mode` on every launch, and there's no Import option under Privacy. Claude Desktop, moving from cloud provider to Claude Enterprise. Fix?**

Those symptoms mean tasks in Claude Enterprise run only in the VM sandbox, and the migration waits while that is so. In this state Claude Desktop hides **Import** in **Settings > Privacy** and writes that log line each time it opens.

Look for `requireCoworkFullVmSandbox` in your policy or profile. If it's present, remove it, then have the user quit Claude fully and open it again. An organization that needs tasks to run only in the VM sandbox is a special case and shouldn't simply drop the key. If the key isn't in the policy or profile, ask your Anthropic account team.